**Do event deltas only work on the session-level stream?**

*I added `event_deltas[]` to my Managed Agents session stream when it shipped in June 2026. Back then I assumed thread streams were left out. Still the case?*

No. Claude Managed Agents session thread event streams gained event deltas on July 22, 2026. Event deltas preview text while the model is still generating it. The thread endpoint began accepting the same `event_deltas[]` query parameter that the session-level stream takes:

```
GET /v1/sessions/{session_id}/threads/{thread_id}/stream
```

With the parameter set, you can preview a subagent's text as the model produces it. One limit affects your design: a connection previews only the thread it is reading. A connection to one subagent's thread stream will not show previews from any other thread in the session.